Modern Streamable HTTP cancellation in the MCP Inspector works by closing a stream. On a connection using the 2026-07-28 revision of the Model Context Protocol over Streamable HTTP, cancelling an in-flight tool call makes the Inspector close the SSE response stream that belongs to that one request. No `notifications/cancelled` message is sent in this case, because the stream closure is itself the cancellation signal in the 2026-07-28 revision. The rule is specific to Streamable HTTP, and stdio connections keep using the notification.